**Q: What was actually wrong with MCP's auth discovery that SEP-985 set out to fix?**

It was stricter than the underlying standard. As of 2025-07-16, when Model Context Protocol (MCP) proposal SEP-985 was written, the MCP spec required a server returning a 401 Unauthorized to include the HTTP WWW-Authenticate header, which told the client where to find the OAuth 2.0 protected resource metadata (the document that points the client to the authorization server). SEP-985 proposed loosening that mandatory-header rule so that MCP would line up with RFC 9728. The proposal is now Final and kept as a historical record, so check the current MCP specification and changelog for the rules in force.